**I already have a hard timeout on my Claude agent. Isn't that enough?**

It bounds the wait, but it leaves a gap. A timeout is a stop, meaning a limit enforced from outside the model by your code or the Claude API, and a stop alone cuts the task off with no answer. The other kind of limit is a signal, a count the model can see and pace itself to, such as a clock. A signal alone has its own weakness: it won't help if a call stalls. Use both. The model then sees the limit coming and answers before the stop has to act. For your timeout, the matching signal is a clock shown to the model.